**Moving a JSON-producing workload from one cloud to another**

If an application depends on Claude replying with JSON in a fixed shape, a move between hosting platforms raises the question of whether that capability is available at the destination. On AWS it is stable through Amazon Bedrock, including bedrock-runtime, and through Claude Platform on AWS. Google Cloud customers have it as stable on Claude Models on Google Cloud, whether Anthropic managed or Google managed. Microsoft Foundry and the Claude API also offer it at stable status. The feature to look for on each of them is structured outputs.